A wilderness-survival course app runs lesson drafting on `claude-fable-5-1` and quick quizzes on `claude-sonnet-5-6`, both from C#. The developer would like declined requests to get a second chance on another model and wonders whether each model needs its own setup.

One setup covers both. Server-side refusal fallback, a beta, applies to `claude-fable-5-2`, `claude-fable-5-1`, `claude-opus-5-6`, `claude-opus-5-5`, `claude-opus-5`, `claude-sonnet-5-6` and `claude-sonnet-5-5`. It is opt-in, and C# code for these models should include it by default on the `client.Beta.Messages` call:

```csharp
Fallbacks = new Default(),
Betas = ["server-side-fallback-2026-07-01"],
```

A decline in a category with a recommended fallback is then re-served by that model in the same call, while other refusals stand. This opt-in is documented only for the Claude API and Claude Models on Google Cloud (Anthropic managed).